**Condensing old turns without losing the latest wording**

Early brainstorming in a chat can often be reduced to a summary, while the field list agreed two messages ago is needed exactly as written. Claude Platform covers this case by letting an application summarize the older part of a conversation and resend the most recent turns word for word behind the summary. This form of on-demand compaction is called keep-tail compaction. Because it is a beta capability limited to certain Claude models, calls to the Messages API must include the `compact-2026-09-04` beta header.